Enterprise Frontier Safeguards (EFS) access on Claude Platform on AWS requires two things during the beta: accepted terms, and a record at Anthropic that the organization doesn't process protected health information (PHI). That record rules out HIPAA readiness for the organization. If the Verification Portal asks about PHI, follow its prompts. If the portal never raises the question, ask your Anthropic account team to add the record.